Site reliability engineer Bao wrapped every outgoing call in a helper that automatically repeats the request after any 503. One night, an upload of a skill bundle for his Claude Enterprise employer gets a 503, the helper tries again, and the second attempt complains that the name is taken.

This particular 503 needs different handling. When Create Plugin (`POST /v1/organizations/plugins`) in the Claude Plugins API returns 503 with `error_code` `registration_pending`, the Plugin and its version were stored, and their IDs are in `details`, but they are not yet usable in claude.ai. Retrying the create returns `plugin_name_taken`, because the stored Plugin already has the name. Bao's helper should check `error.details.error_code`, skip the retry, and create a version on the stored Plugin instead, which completes it. The Plugins API is for Claude Enterprise organizations only, not Claude Console organizations or those with HIPAA readiness enabled.